**Q: QuickDesign UGC pipeline: how does the agent know the default model still exists? And what if it's gone?**

For non-trivial requests, the UGC video pipeline in the QuickDesign skill (anthropics/claude-plugins-community) tells the agent to run a pre-flight check against the model registry with the QuickDesign CLI:

```bash
quickdesign video models | jq '.data[] | select(.slug | contains("r2v") or contains("v2v"))'
```

The agent looks for `seedance-2.0-r2v` (Seedance 2.0 reference-to-video), the pipeline's default. If it is no longer listed, the registry has moved on, and the agent picks the closest replacement. The rest of the pipeline still applies. Only the syntax details in the model card, `../models/seedance-2.0-r2v.md`, need adjusting, or a new model card needs to be added.